The Trello connector on Claude lets a user enrich Trello content without having to open the Trello app. Its Claude marketplace listing demonstrates this with a wedding example: "Review the tasks I have on my wedding planning board and add anything missing." Claude is asked there to go over the tasks already on the board and then add the ones that have been left out.